Cross-surface availability of custom Agent Skills is not automatic. The Claude API, claude.ai and Claude Code are separate surfaces, and custom Skills do not sync between them. A Skill uploaded to the API is unavailable on claude.ai and in Claude Code, and the reverse holds as well: one added on claude.ai or in Claude Code is not available through the API. Every surface needs its own upload and its own ongoing management.